**Decision guide: which key to use for project reports across several organizations**

A parent organization with child organizations has a choice of keys when it calls the Usage and Cost Analytics API on Claude Platform for reports by project or project tag, a beta feature (header `analytics-usage-cost-2026-08-24`). The right key depends on the dimension that the request uses.

**Are you grouping or filtering by project tag?** Use each child organization's Analytics API key. With the parent organization's key, the API returns a `400` error. A child's key doesn't remove the other conditions: the request still fails with `400` if that organization has no access to project tags, or if it groups by a tag key the organization hasn't created. The tags page at https://claude.ai/admin-settings/tags in claude.ai shows the tag's name to check the key against.

**Are you grouping or filtering by project?** A parent organization's key runs into a `400` error when an organization read by the request doesn't have access to project tags. Narrow the request by listing the other organizations, the ones that have access. Suppose a parent reads three organizations and one lacks access: name the remaining two. The parameter's spelling depends on the client.

| Client | Parameter |
| --- | --- |
| Base name | `organization_ids` |
| curl | `organization_ids[]` |
| Java | `organizationIds` |
| PHP | `organizationIDs` |
| C# | `OrganizationIds` |
| Go | `OrganizationIDs` |

Listing organizations fixes this one error, and the API's other rules for parent organizations continue to apply.